For a recipe-planning tool, Lucía wants to print every message as Claude works through its tool calls and then save only the closing one. So far she overwrites a `last` variable on each pass of the loop.

`BetaToolRunner.done()` in the Anthropic TypeScript SDK replaces that variable. A `BetaToolRunner` is the object that the beta `toolRunner()` call returns, and its `done()` method waits for the conversation to complete and returns the final message. The order matters: Lucía consumes the iterator with `for await` first and calls `done()` afterwards. The method that eagerly reads the stream by itself is a different one, `runUntilDone()`. The promise from `done()` rejects if the run fails.

```ts
for await (const message of runner) {
  console.log('Message:', message);
}

const finalMessage = await runner.done();
```